A science teacher who codes on weekends wants to get a browser research assistant running but would rather be guided than puzzle through each step. He also wants somewhere to look when something goes wrong.

The Chat SDK × Claude Managed Agents quickstart (`managed-agents/chat-sdk` in anthropics/claude-quickstarts) keeps its setup walkthrough, gotchas and debugging notes in `skill.md`. With Node 22.9 or later and Anthropic auth (an API key, or `ant auth login` once), he runs:

```bash
cd managed-agents/chat-sdk
claude "walk me through setting up the Chat SDK and Claude Managed Agents"
```

Claude reads `skill.md` and drives the whole setup. He can also read the file himself. "getUser is the security boundary" concerns the demo `getUser` function, which trusts every caller, and "Two held streams, no webhooks" holds the porting notes for moving the analyst to another chat surface.